An online shop owner, Callum, has forty product photos to resize in the photo editor installed on his computer. The editor isn't a website or a connected tool, and he has been doing the clicks by hand each week.

Computer use, a beta feature of the Claude desktop app, lets Claude work in other apps and programs by using the screen, mouse and keyboard. Callum turns it on in Settings. From then on, Claude uses it on its own when a task needs it, and he can also ask for it directly. His request might read, "Resize these images in my photo editor and export them to this folder."

He should expect to see activity on his screen, because Claude is moving the cursor and typing while it works.